Which syntax suits a field on a Claude API object depends on whether the Anthropic Ruby SDK knows that field. For known fields, Ruby pattern matching like `obj => {prop: prop}` can bind the value to a variable. For any field at all, unknown ones included, index the object with a symbol: `obj[:prop]`. These work on parameter objects and response objects alike, since all of them inherit from `Anthropic::Internal::Type::BaseModel`.